"Who else can make this?" an operations lead asks about a plated fastener. He knows of several shops in the company's records but not which ones the plant has cleared for this kind of work.

In Step 8, the `supplier-quote-request` skill in Anthropic's Claude for Manufacturing plugin has Claude draw candidates from three places. The first is the `### Approved suppliers` table in `## Plant context`, matched on the commodity, with the match stated. The second is vendors in the ERP system that fit the commodity. The third is the incumbent, the current supplier, included for comparison. Each candidate appears with its requalification path. A vendor that is not on the approved table is listed as *not confirmed approved*, so the lead can tell the two groups apart. Claude reads `reference/supplier-loop.md` for this step.